The compared prefix is the part of a Claude API request that preserved thinking examines to confirm that the conversation before a replayed thinking block is unchanged. Today it excludes `model`, `max_tokens`, `temperature` and other sampling parameters, `tool_choice`, `metadata`, `stop_sequences`, `stream`, `service_tier`, `output_config` (effort included) and the `thinking` configuration. A new value for any of these between requests is not an edit. One of them has a separate effect: changing `model` triggers the model check, a different test.